Visual elements that mimic Claude Code are not allowed in products that partners build on Claude Managed Agents (beta). The same rule names Claude Code-branded ASCII art, meaning pictures or logos drawn with text characters. The branding guidelines thus cover a product's appearance as well as its wording, where "Claude Code" and "Claude Code Agent" are also disallowed names.